Escalating to a human, or handing back the best attempt with caveats attached, gives a draft-and-check agent loop a way out once it hits a cap on iterations. Anthropic describes this combination of limit and fallback as the safeguard against an endless loop. The risk arises when the drafting agent is unable to fix what the checking agent flags, so the system goes back and forth without converging. Anthropic lists that stall among the weaknesses of the generator-verifier pattern.